The owner of a small wholesale business keeps orders, invoices and shipments in several online systems. She wants Claude to work with that data, but nobody on her staff has time to program an integration for each one.

AnythingMCP, a plugin listed in the Claude marketplace, addresses this. It turns the APIs a business already runs on into MCP tools, meaning tools that Claude can use, and the user does not write a connector. Its listing describes two routes. The first is a catalogue of 180+ ready-made connectors, each added with one click. The second covers systems outside that catalogue: AnythingMCP can turn any REST, SOAP, GraphQL or SQL API into MCP tools. She would check the catalogue for her systems first and bring in any remaining API through the second route.